**sessionKey, sessionKeyV2 and activitySessionId**

`sessionKey`, `sessionKeyV2` and `activitySessionId` are Anthropic's first-party authentication cookies, set on anthropic.com, claude.ai and console.anthropic.com. Their lifespans differ: `sessionKey` lasts 1 month, `sessionKeyV2` lasts 1 hour and `activitySessionId` lasts 12 hours. All three belong to the Necessary category, which provides basic functionality of Anthropic's Services, so a visitor cannot refuse them.